The CloudFormation deploy for a news-summary service's new S3 bucket fails, and the terminal doesn't make the cause obvious. The developer's habit is to rerun with `--debug` and paste everything into a support message.

She should avoid that flag. Debug output can contain her AWS session token, so `--debug` doesn't belong on any of these commands.

The bucket is customer-owned storage for Enterprise Frontier Safeguards (EFS, in beta), deployed with a file from the Claude Console's **Connect storage** dialog. For a failure other than an `Fn::Select` error, she has two ways to find the reason. The **Create in AWS** step displays two read-only commands beneath the deploy command, and she can run those. Alternatively, she can open the stack in the AWS CloudFormation console and read its **Events** tab.

If the cause remains unclear, she sends the complete output to her Anthropic account team.